**Where did this tracking number come from?**

*I pull order details out of customer messages with Claude structured outputs on `claude-opus-5-6`. One result had a tracking number that appears nowhere in the message. How does that happen with a schema?*

Check whether that property accepts `null`. The likely cause is that the message had no tracking number and your schema gave Claude no way to say so. When the input lacks a value for a property that doesn't allow `null`, Claude might make one up, on `claude-opus-5-6` as on other models that support structured outputs.

Leave `tracking_number` in the required list and change the property so that `null` is a valid value. Do the same for every property that your inputs might not contain.